**Q: I'm new to building MCP servers. Is there some way to label my tools so that a client knows how they behave, and can the client rely on those labels?**

The labels are called tool annotations, and their purpose is to help clients understand a tool's behavior. The best practices reference in the mcp-builder skill (anthropics/skills repository) lists four, each of them a boolean:

- `readOnlyHint`, default false
- `destructiveHint`, default true
- `idempotentHint`, default false
- `openWorldHint`, default true

A client can rely on them only to a limited degree. The reference marks this point as important: "Annotations are hints, not security guarantees." Clients should not make security-critical decisions based solely on annotations.